**I pull hourly rows from the Claude for Government Analytics API with `time_bucket_width=1h`. I read the 13:00 hour, read it again later, and the numbers went up. I thought a finished hour was final?**

An hour's figures can still rise after you read them. The API counts a request to Claude when the request ends, but places it in the hour in which it started. A request that starts at 13:58 UTC and ends after 14:00 isn't counted until it ends, and it is then added to the 13:00 hour.

If your tool stores hourly rows, read recent hours again and replace the earlier values. Also check `data_refreshed_at`, the time the figures run up to: a row whose `ending_at` is later than that covers only part of its period.